**Q: I assumed the timestamp on an assistant message marks when Claude started replying. Is that what the Compliance API gives me?**

No, it marks the end of the reply. In a Get chat messages response from the Claude Compliance API (`GET /v1/compliance/apps/chats/{claude_chat_id}/messages`), each entry of `chat_messages` has a `created_at` date-time whose meaning depends on the sender.

For a human message, `created_at` is when the person sent it. For an assistant message, it is when the assistant completed its last content block, content blocks being the `text`, `tool_use` and `tool_result` items in a message's `content` array. If you build a timeline from these values, read the assistant's timestamp as the completion time of its message.